A wholesale bakery's developer saved a new credential to disk after a leak, yet Claude still cannot reach the order system. Writing the file was only the first step.

With a Docker Compose install of a Claude Enterprise MCP tunnel, the tunnel client must be recreated once the new connect token is in `data/connect-token`. From the deployment directory, run:

```bash
docker compose up -d --force-recreate --no-deps tunnel-client
```

Then read the client's log:

```bash
docker compose logs tunnel-client
```

Two things mark success. The log shows `relay authenticated`, and it contains no `at capacity` line. If either check fails, the developer looks up the cause among the documented tunnel client errors before treating the token replacement as finished.